Work that keeps running after a laptop is closed, and that already reflects earlier decisions, is done by cloud threads in a redesigned Claude project. These threads use the project's memory to know what has been decided. The project's instructions, by contrast, are the starting point for every new thread. Redesigned Claude projects are in beta on Team and Enterprise plans as of November 30, 2026.